**Q: Can Claude Tag do recurring work on its own, or does someone have to ask each time?**

It can handle recurring work. You can ask Claude in Slack to create loops, which handle cyclical tasks on a schedule or in response to unusual changes. For help designing one, ask @Claude what repetitive jobs it has seen in your channels and how it can help. Anthropic's data team listed four kinds it had implemented as of its August 13, 2026 article: proactive readouts, test monitoring, observability, and triage. The proactive readout is a summary before a weekly standup covering what moved last week, how it compares to the week prior, and what's worth noting.